**How to install the PR Review Toolkit and ask it for a review**

These steps cover pr-review-toolkit, the pull request (PR) review plugin from Anthropic's claude-plugins-official repository.

**Step 1: Install the plugin.** Its README says to install it from your personal marketplace:

```bash
/plugins
# Find "pr-review-toolkit"
# Install
```

If needed, the plugin can instead be added manually to settings.

**Step 2: Learn the agent names.** Installing the plugin brings six review agents: code-reviewer, code-simplifier, comment-analyzer, pr-test-analyzer, silent-failure-hunter and type-design-analyzer.

**Step 3: Ask a focused question to run one agent.** Phrase a question that matches an agent's focus area. According to the README, Claude then triggers the appropriate agent automatically. It gives these examples:

```
"Can you check if the tests cover all edge cases?"
→ Triggers pr-test-analyzer

"Review the error handling in the API client"
→ Triggers silent-failure-hunter

"I've added documentation - is it accurate?"
→ Triggers comment-analyzer
```

**Step 4: List several concerns to run a comprehensive review.** When you want a thorough look at the whole PR, name multiple aspects in a single request:

```
"I'm ready to create this PR. Please:
1. Review test coverage
2. Check for silent failures
3. Verify code comments are accurate
4. Review any new types
5. General code review"
```

A request of this kind triggers all the relevant agents, and they analyze different aspects of the PR. Step 3 suits a single concern, such as test edge cases, while step 4 suits a PR that touches tests, error handling, comments and types at once.